Skill refresh for an analytics agent should match the pace of the data models, according to Anthropic's data team, which described its Claude Tag agent in Slack in August 2026. Skills are the markdown files that instruct Claude, and data models can change several times a day: a column is renamed, a metric definition corrected, a table deprecated. An agent reading a stale skill gives an outdated wrong answer with full confidence, the team said. In Slack, a user may see only a data point or two, with no dashboard trend lines or related metrics for a "sniff test," and is likely to accept the answer if the data is unfamiliar.